**Q: What can Claude create through the Check server? Tool names, please.**

The Claude marketplace listing for Check, the US payroll infrastructure platform whose server connects Claude to the Check Payroll API, includes these creation tools:

- `create_company` and `create_company_group`
- `create_contractor`
- `create_bank_account`
- `create_benefit` and `create_company_benefit`
- `create_communication`
- `create_company_provided_document`
- `create_component`

A tax tool with the same prefix, `create_company_tax_elections`, is listed too. These names are a selection, since the listing puts the server's total at over 270 tools across 18+ toolsets.